"Cite verification — required before use" is a notice carried in the output of the legal-clinic memo skill in Anthropic's claude-for-legal repository. It states that any framework rules, cases or statutes suggested in the memo were generated by an AI model and have not been verified. Before relying on a citation or including it in client work, the student must run it through Westlaw, CourtListener or the clinic's research platform, checking accuracy and current good-law status. Unverified citations are to be flagged to the supervisor.